A developer building with Claude Managed Agents who wants to influence how much the agent reasons should set effort on the agent's model. Passing a token budget for thinking is not an option in that product. Choosing such a budget is exclusive to the Messages API, where it is the `budget_tokens` value of extended thinking, the deprecated mode for earlier models such as Claude Haiku 4.5.